**Q: I set `CLAUDE_CODE_GIT_BASH_PATH` to `git-bash.exe`. The file definitely exists, and any existing shell path should work, so why is Claude Code on Windows ignoring it?**

Existing isn't enough from Claude Code v2.1.219 on, because the file name is checked too. Only `bash.exe`, `sh.exe`, `bash`, and `sh` are accepted. `git-bash.exe` is the Git for Windows launcher and isn't on that list, so Claude Code disregards the variable and auto-detects Git Bash as though you had never set it. A path that doesn't exist is handled identically. In both cases Claude Code logs a warning, which you can see with `--debug`. Change the value to the `bin\bash.exe` in your Git installation.